**Q: What topics does the ai-governance-legal cold-start interview cover to work out our AI regulatory footprint?**

Five prompts make up this part of the cold-start interview, the setup conversation for the ai-governance-legal plugin in Anthropic's claude-for-legal repository:

1. **Jurisdictional footprint:** where customers, employees, data subjects and business operations are, and whether AI touches people in any of those places.
2. **Cross-border AI regimes:** if the company has users, customers or employees outside its home jurisdiction, whether those jurisdictions' AI regimes reach its activity.
3. **US state AI laws** in the states where it operates.
4. **Sector regulation** from the relevant regulators.
5. **Contractual requirements** from enterprise customers.

Together they describe the footprint, meaning the set of rules and commitments that could reach the company's use of AI.